Sessions in Claude Managed Agents (beta) are stateful resources, and a session's transcript persists until you delete it. As for Zero Data Retention (ZDR), Managed Agents is classed as not eligible. That status has a single exception, which requires two conditions together: the Managed Agents deployment is self-hosted, and it falls under Legacy ZDR.